**Q: Reviewing a teammate's client for the Zoom Auto Dialer API. They update a call list with PATCH on the same URL they use to fetch and delete it. I believe that's right, but can you confirm?**

Your teammate has it right. A single call list in the Zoom Auto Dialer API is addressed at `/dialer/call-lists/{callListId}`, and three methods operate on that path:

```
GET    /dialer/call-lists/{callListId}
PATCH  /dialer/call-lists/{callListId}
DELETE /dialer/call-lists/{callListId}
```

GET retrieves the call list (operation ID `GetCallListbyID`), PATCH updates it (`UpdateCallList`) and DELETE removes it (`DeleteCallList`). All three fall under the Call List Management tag in the Auto Dialer reference of the Zoom plugin, a partner-built Claude plugin in the anthropics/knowledge-work-plugins repository. That reference mirrors the official Zoom API Hub OpenAPI document for Auto Dialer.